**Do I write the App Attest handshake myself?**

*I'm ready to wire up `DCAppAttestService` and token refresh for Claude. What do I have to implement?*

None of that code is yours to write. With `.appAttest` as the `auth:` value, the beta Claude for Foundation Models Swift package performs the flow automatically. On the app's first use of Claude on a device, three things happen:

1. The app asks Anthropic for a challenge.
2. It attests the device through Apple's `DCAppAttestService`.
3. It trades the verified attestation for an access token.

As tokens expire, the package requests replacements. Your part is setup: adding the App Attest capability in Xcode, registering the app in the Claude Console, and passing the resulting client ID to `.appAttest(clientID:)`.